**In Go I learned to unset `ANTHROPIC_API_KEY` before using `option.WithProfile`, and to delete `X-Api-Key` when sending a token per request. Still needed in v2?**

Neither workaround is necessary in the Anthropic Go SDK v2 (API version `2026-10-21`).

In v1, `ANTHROPIC_API_KEY` and `ANTHROPIC_AUTH_TOKEN` took priority over `option.WithConfig`, `option.WithProfile` and `option.WithFederationTokenProvider`. With v2, a single credential option given to `anthropic.NewClient` is used as passed, and no credential is read from the environment or from a profile on disk.

```go
client := anthropic.NewClient(option.WithProfile("work"))
```

At request level, a credential option replaces the client's credential for that request. `option.WithAuthToken` on a call is sufficient, so you can delete the `option.WithHeaderDel("X-Api-Key")` that used to accompany it.